A data engineer named Oluwaseun is loading Claude artifact statistics into his company's warehouse. He built a loop to fetch page after page, yet every run stops after the first request, and he suspects rows are missing.

For the request he makes, this is the expected behavior. He calls the Claude API's Get Artifact Activity endpoint, `GET /v1/organizations/analytics/artifacts`, with only a `date`. A successful call answers with HTTP 200 and a JSON object holding two top-level fields. `data` is the array of artifact activity rows, and `next_page` is a pagination cursor. An ungrouped query returns its full result at once, so `next_page` is always null there.

Pagination applies only when the request uses `group_by[]` to break results out by product, user or RBAC group. In that case he passes the `next_page` value back as the `page` parameter. The endpoint requires a key with the `read:analytics` scope.